Data retention for Claude in Amazon Bedrock falls under Amazon Bedrock, which governs data handling for this offering. AWS publishes the details in its "Data protection in Amazon Bedrock" documentation, at https://docs.aws.amazon.com/bedrock/latest/userguide/data-protection.html. Claude in Amazon Bedrock is the offering that serves the Messages API on the `bedrock-mantle` endpoint, running on AWS-managed infrastructure.